"Is that sequence actually doing anything?" asks the director of a tutoring center. Kwame, who set up the GoHighLevel follow-up for new inquiries a month ago, has no numbers to give her.

He can get them with check-automation-results, one of the skills in the Workflow Builder for GoHighLevel plugin from the Claude marketplace. According to the listing, the skill shows how a GoHighLevel workflow performs: how many people entered, finished, replied or left, and which steps fail and why. It is intended for questions such as how many people a workflow reached. Kwame names the workflow and asks how it is performing. If his question were instead about a single parent who missed a message, the plugin's trace-contact skill is the one built for individual cases.